**I added a wildcard import for `com.anthropic.models.beta.agents` thinking it covered everything in Claude Managed Agents. Agent updates compile, but my message-sending code doesn't. Why?**

The Java SDK splits these classes across two packages. `AgentUpdateParams`, which describes an update to an agent, is in `com.anthropic.models.beta.agents`, so your wildcard picks it up. A user message, though, is an event sent to a session, and its classes are in `com.anthropic.models.beta.sessions.events`. Those are `EventSendParams`, the params for the send call, and `BetaManagedAgentsUserMessageEventParams`, the message event itself. A class that does both jobs needs these imports:

```java
import com.anthropic.models.beta.agents.AgentUpdateParams;
import com.anthropic.models.beta.sessions.events.BetaManagedAgentsUserMessageEventParams;
import com.anthropic.models.beta.sessions.events.EventSendParams;
```

The split mirrors the calls, `client.beta().agents().update(...)` and `client.beta().sessions().events().send(...)`.